**Resumable Messages: three properties of an unfinished `thinking` block**

Resumable Messages, when turned on in the Claude API, treats a `thinking` block that Claude hasn't finished in three ways. The block doesn't appear in the response's `content`. It carries no signature. It can't be sent back in a later request. The token is the only thing that continues the unfinished thinking.